`thinking_config_enabled` is the entry on `messages` in the Claude API reference that lists the request fields for extended thinking. Extended thinking is the thinking type `"enabled"`, and it takes a fixed budget in `budget_tokens`. The setting is deprecated. It is intended for earlier Claude models where adaptive thinking isn't available, such as Claude Opus 4.5 and Claude Haiku 4.5. Migration consists of moving requests that set `budget_tokens` to adaptive thinking and effort.